# Incident Review: Cache Loss After a Tool Was Deleted

**System.** A Python deployment agent on the Claude API, running Claude Sonnet 5 with prompt caching.

**What happened.** When a release freeze began, the application deleted `deploy_build` from the `tools` array of conversations in progress. Each affected conversation lost its whole prompt cache.

**Cause.** The `tools` array forms the very front of the prompt prefix, so any edit to it invalidates the entire cache. The array is normally left fixed for a conversation's lifetime.

**Remedy.** Mid-conversation tool changes (beta) add and remove tools between turns while the cached prefix survives. The application now leaves `tools` as first sent and appends a removal:

```python
messages.append({"role": "system", "content": [
    {"type": "tool_removal", "tool": {"type": "tool_reference", "name": "deploy_build"}},
]})
```

**Conditions the team had to meet.**

- *Model.* Claude Sonnet 5 does not support the feature, so the agent moved to Claude Sonnet 5.5. The other supported models are Claude Sonnet 5.6, Claude Haiku 5.5, Claude Opus 5, Claude Opus 5.6, Claude Opus 5.5, Claude Opus 4.8, Claude Fable 5, Claude Fable 5.1, Claude Fable 5.2, Claude Mythos 5, Claude Mythos 5.1 and Claude Mythos 5.2.
- *Header.* Requests send `inline-tools-2026-09-15`. The alternative, `mid-conversation-tool-changes-2026-07-01`, also handles a removal by reference and is the only option on Bedrock Mantle and Vertex.
- *Position.* The removal message is valid in two places: directly before an assistant message, or at the end of `messages`. When a freeze starts while a user message is pending, the application appends the user message first and the removal after it, so that the removal is last.